A partner preparing for an investment committee meeting wants a grid showing returns at different purchase prices and exit prices, and she wants proof that the grid is connected to the real model.

The lbo-model skill, from the model-builder plugin in Anthropic's financial-services GitHub repository, builds that proof into its checklist for LBO (Leveraged Buyout) sensitivity tables. The grid must have odd dimensions, 5×5 or 7×7, so there is a true center cell. Axis values run symmetrically around the base case:

```
[base-2Δ, base-Δ, base, base+Δ, base+2Δ]
```

With a 10.0x base entry multiple, that could be 8.0x through 12.0x. The center cell's output must equal the model's actual IRR (internal rate of return) or MOIC (total proceeds divided by total investment), which confirms the table is wired correctly. That cell is highlighted with medium-blue fill `#BDD7EE` and bold font.